**`permission_error` and how your own organization pays**

A `403 permission_error` lacking an error code may point to your organization's billing arrangement. Under linked billing, a Claude Platform beta, Anthropic can bill customers on your behalf only if it bills your organization directly. When it doesn't, Claude API requests that bill a customer are refused this way. The fix is to bill customers from an organization that pays Anthropic directly.